InfoTrack, as its Claude marketplace listing states, delivers "authoritative, source-of-truth data". The listing says that this data powers three kinds of workflow directly within Claude: due diligence, conveyancing and compliance. The description of the data as authoritative is the listing's own claim about the plugin, which handles Australian legal, property and compliance searches.